**Why a result replacement may need a new thread**

An application wants to swap an async tool call's `running` result for a final one in a message that it has already sent to the Claude API. In some conversations no follow-up request can alter that message. The fix is to change the block in the application's own copy and then replay the whole conversation in a fresh thread. The restriction applies to conversations on a message thread.